Choosing the API version for a Claude Messages call on Microsoft Foundry happens outside the JSON payload in the curl example. The value `2026-10-21` is sent as a request header, together with a second header declaring `application/json` as the content type. The version header is spelled with a hyphen, `anthropic-version`:

```bash
-H 'anthropic-version: 2026-10-21' \
-H 'Content-Type: application/json'
```